**Why Claude Code declines to change a Shift-JIS, GBK or Windows-1252 file**

A file saved in a legacy encoding, a UTF-8 file with broken or truncated characters, and a binary file have one thing in common: their bytes fail to decode as UTF-8. Should Claude try Edit, Write, or NotebookEdit on any of them, Claude Code blocks the operation. No bytes are written, so the original content is intact. Claude reads the refusal in the tool result, which begins `File is not valid UTF-8`.